**Using an API key as a bearer token to list external keys**

With an Anthropic API key stored in the environment variable `ANTHROPIC_API_KEY`, one curl command retrieves the external key configs of your organization from the Claude API. The key is sent as a bearer credential, and the double quotes around that header let the shell substitute the variable. The endpoint that responds is the beta List External Keys operation.

```bash
curl https://api.anthropic.com/v1/organizations/external_keys \
    -H 'anthropic-version: 2026-10-21' \
    -H "Authorization: Bearer $ANTHROPIC_API_KEY"
```